A university's Slack administrator knows only the code Slack assigns to the physics department's workspace, and wants Terraform to find that workspace's Claude settings. The Anthropic Terraform provider's `anthropic_beta_claude_tag_slack_workspace` data source deals with two different identifiers, and they go in different places.

The `id` argument is the workspace's identifier and starts with `slws_`. Slack's own identifier starts with `T`, such as `T0123ABCD`, and appears as `slack.workspace_id`. That second value belongs in `find_one_by.slack_workspace_id`, which takes Slack's identifier for one workspace and not its `id`:

```hcl
data "anthropic_beta_claude_tag_slack_workspace" "physics" {
  find_one_by = {
    slack_workspace_id = "T0123ABCD"
  }
}
```

With `slack_workspace_id`, `data` holds that workspace alone, or nothing when the workspace is not set up.